**Deleting the left or right part of a line in Claude Code**

To remove everything on a line before the cursor in Claude Code's interactive prompt, press `Ctrl+U`; pressing it again continues the clearing across lines of a multiline draft. A Mac user who presses `Cmd+Backspace` in iTerm2 or Terminal.app triggers this same shortcut, because those terminal emulators, among others, map one to the other. Removing everything after the cursor up to the line's end is the job of `Ctrl+K`. Neither deletion discards the text, since both keep it stored for pasting.